**Q: I know the triage-nda skill dislikes non-competes and very long terms. What about the subtler stuff on definitions, IP, money and audits? What pushes those into RED?**

RED, the classification for significant issues in the `triage-nda` skill of Anthropic's legal plugin (knowledge-work-plugins repository), is triggered by any one of these as well. A definition of confidential information is overbroad if it could capture public information or independently developed materials. A residuals clause is too broad if it effectively creates a license to use confidential information. An IP assignment or license grant hidden in the NDA triggers RED, and so do liquidated damages or penalty provisions. Audit rights count when they lack reasonable scope or notice requirements. The list also includes a highly unfavorable jurisdiction combined with mandatory arbitration.